**Q: Once our Connectors Directory listing has an allowlist, can we build our MCP App as if Claude's link confirmation no longer exists?**

Plan for it anyway, because the **Open external link** modal still comes into play in several cases. A `ui/open-link` request shows it for web destinations that aren't in your **Allowed link URIs** field, and for destinations added since your last published directory update. Requests without user activation, meaning no real gesture such as a button click came first, don't bypass it either. Your app may also run outside the directory during development or in self-hosted deployments, as a custom or local connector, and those can't declare an allowlist. The app should stay usable whenever the modal appears.